**Q: A colleague told me to "enable the API key exception" for our Claude org, but I can't find anything with that name in the Console. What am I looking for?**

The label in the Claude Console reads **Allow API keys to perform sensitive actions**. You'll find it on the Security page, https://platform.claude.com/settings/security, and an admin makes the exception by turning it on.

Sensitive actions are the Admin API requests that can change who has access, weaken your organization's protections or move its data, such as `POST /v1/organizations/invites`. They normally need an access token with the `org:admin` scope. Before enabling the toggle, weigh the risk: a person who finds a leaked key could run those requests too, for instance inviting themselves as an admin with a Console Admin API key. Turn it back off when nothing needs it.